**Argument Transformation pattern**

Argument Transformation expands shorthand arguments given to a Claude Code slash command. The advanced-workflows reference of the command-development skill, in Anthropic's plugin-dev plugin, does this with a `case` statement on `$1`, the first positional argument. Its example maps `d` or `dev` to development, `s` or `stg` to staging, and `p` or `prod` to production. The `*)` branch passes any other value through unchanged.

```markdown
case "$1" in
  d|dev) ENV="development";;
  s|stg) ENV="staging";;
  p|prod) ENV="production";;
  *) ENV="$1";;
esac

Deploying to: $ENV
```